Playing a pre-recorded file such as `audio.pcm` through a Zoom Video SDK virtual microphone on Windows takes one extra line in the registration code of the Zoom plugin's "Send Raw Audio" example. The line is not mandatory. If no file is open, the example's send loop generates a 440 Hz sine wave. The file is assigned ahead of handing the mic to `setExternalAudioSource()`:

```cpp
virtualMic->SetAudioFile("audio.pcm");
audioHelper->setExternalAudioSource(virtualMic);
```

The optional method doing this is `VirtualMic::SetAudioFile()`.